**What do people actually build with the Compliance API directory endpoints?**

*We got access, I've skimmed the endpoint names, and I'm trying to pitch a first project. Also, would it need a key for every subsidiary?*

Three uses are typical for these endpoints, which expose a Claude Enterprise organization's linked organizations, users, roles, and groups:

- Seeding eDiscovery user lists.
- Building reporting dashboards.
- Reconciling group membership against an external system of record.

None of them needs a key per subsidiary. When a Compliance Access Key covers the parent organization, it returns data from every linked organization beneath that parent, so one key reaches the whole tree. For directory enumeration, create that key with both `read:compliance_org_data` and `read:compliance_user_data`, because the user and group-member endpoints require the second scope.